# MCP File Uploads working group

File Uploads is a Model Context Protocol (MCP) working group with a single lead, Den Delimarsky (GitHub `localden`). The group focuses on declaring file inputs for tools and elicitation, with the aim that hosts can offer native file pickers. On Discord, its channel is `#file-uploads-wg`. Like the other MCP working groups, it runs under a charter.